Anthropic's product-management plugin, hosted in anthropics/knowledge-work-plugins on GitHub, has Claude write specs, plan roadmaps, synthesize user research, keep stakeholders updated and track the competitive landscape. It lists twelve connectors to external tools: Slack, Linear, Asana, Monday, ClickUp, Jira, Notion, Figma, Amplitude, Pendo, Intercom and Fireflies.